Marek's team prototyped in a cloud environment on the Claude API and now wants the same environment to be a self-hosted one. He sends an update containing self-hosted settings and gets HTTP 400 back.

The request shape is not what failed. In the Claude API's beta Update Environment method, `POST /v1/environments/{environment_id}`, the `config` parameter takes a `BetaCloudConfigParams`, a `BetaSelfHostedConfigParams` or null. An environment's type, however, cannot change after creation. When `config.type` differs from the type stored for the environment, the call fails with HTTP 400, and `error.details.error_code` in the response body holds `invalid_config_type_change`.

Marek's environment is stored with `"type": "cloud"` in its `config`, so any `config` he sends for it must keep that type. Updating cannot convert it to self-hosted, and the same rule blocks the opposite conversion.